**Q: If my hook just echoes some text, will Claude see it? I want to pass along a note when a Claude Code session starts.**

Yes, for a `SessionStart` hook that exits 0. Claude Code adds a hook's stdout to Claude's context when the hook exits 0 on one of these events:

- `UserPromptSubmit`: a prompt is submitted, before Claude processes it
- `UserPromptExpansion`: a user-typed command expands into a prompt
- `SessionStart`: a session begins or resumes
- `PostModelSwitch`: the session's model has changed

The condition is that Claude Code treats the output as plain text. So a `SessionStart` command hook that prints your note to stdout and exits 0 puts that note in front of Claude.